How big is the job? That is what an engineering manager, Fatima, needs to know before she estimates the effort of wrapping one of Zoom's product interfaces in an internal client library.

According to the Revenue Accelerator reference in the Zoom plugin, a partner-built Claude plugin in the anthropics/knowledge-work-plugins repository, the Zoom Revenue Accelerator API has 75 endpoint operations across 51 path templates. They are grouped under 6 tags:

| Tag | Operations |
|---|---|
| Accounts | 2 |
| Conversations | 34 |
| CRM | 12 |
| Deals | 8 |
| ScheduleMeetings | 1 |
| Teams | 18 |

Operations outnumber path templates because one path can carry several methods; `/zra/conversations`, for example, has both GET and POST. Fatima sees that Conversations is the largest tag with 34 operations, followed by Teams with 18, while ScheduleMeetings has a single one.